**Auto** and **Manual** are two permission modes in the Claude Code VS Code extension, where a permission mode decides when Claude asks for approval. In **Auto**, a second model reviews most actions instead of asking you. In **Manual**, Claude asks your permission before file edits and before most shell commands. Either mode is selected by clicking the current mode's name at the bottom of the prompt box.